**Token totals that grow too fast in a chat tool**

Priya maintains an internal chat assistant built on the TypeScript Agent SDK. It keeps one streaming-input session open for many turns, and her dashboard adds up the token counts from every final result message. After ten turns the numbers look far too high.

The cause is how `modelUsage` behaves. This field on `SDKResultMessage`, the final message of a turn, holds per-model totals, and in streaming-input sessions those totals are cumulative across turns. Each result already includes the earlier turns, so summing counts them repeatedly. Priya should read only the latest result:

```typescript
// inside the loop over query() messages
if (message.type === "result") {
  latestTotals = message.modelUsage; // replace, don't add
}
```

A related rule applies to resumed conversations: a call that resumes a session also counts the per-model totals restored from that session's earlier calls, so its `modelUsage` covers more than the new work.